**The server under test in the MCP Inspector**

The server under test is the Model Context Protocol server that you connect to the MCP Inspector (v2) in order to examine it. The Inspector regards it as untrusted input. Whatever the server sends is escaped, sandboxed or bounded. A server can also steer some OAuth requests, and the Inspector keeps those requests away from cloud metadata services.